# Design note: a tool-using agent on Claude Sonnet 5.5 with thinking off

**Goal.** The agent runs on Claude Sonnet 5.5 through the Claude API and should act without thinking before each response.

**Thinking setting.** Claude Sonnet 5.5 returns 400 for `thinking: {type: "disabled"}`, so the agent uses the model's own off switch:

```json
{
  "model": "claude-sonnet-5-5",
  "thinking": {"type": "between_tools"},
  "output_config": {"effort": "high"}
}
```

In this mode the model skips thinking before it responds. The brief updates it writes between tool calls are delivered as thinking blocks, so the response parser must still expect that block type. The alternative considered was leaving thinking on at a lower effort.

**Constraints of `between_tools`.** Effort stays at `high` or below, since `xhigh` and `max` return 400. It also stays fixed, because a per-message effort change returns 400. The `thinking` object carries no `display`, `budget_tokens` or `block_binding`. The setting is applied only to this model; any other returns `"thinking.type.between_tools" is not supported for this model.`

**Advisor tool.** Claude Sonnet 5.5 is the executor, the model that handles the request, and the advisor tool has a separate `model` field. Configuration validation blocks Claude Opus 4.8, Claude Opus 4.7, Claude Opus 4.6, Claude Sonnet 5 and Sonnet 4.6 in that field, as each gives a 400 with this executor.

**Conversation history.** Claude Sonnet 5.5 thinking blocks fall under the history-editing check, which reports an invalid signature if the system prompt, tools or earlier messages changed after a block was produced. When `prefix_mismatch_behavior` is unset, a failing request might or might not receive the 400. That field lives under `thinking.block_binding`, which Claude Sonnet 5.5 accepts only with thinking on. This agent therefore leaves earlier content unedited.